**Letting each customer bring their own OAuth client**

Lucas sells project-tracking software to architecture firms. Each firm has its own server address, and their authorization servers can't register clients automatically, though a firm's administrator can create an OAuth client by hand.

The `custom_connection` authentication type for Claude connectors, also called credentials entered at connection time, suits this. It asks each customer for the OAuth client that Claude should use, instead of Claude registering one or Anthropic holding one.

Every customer must be able to create an OAuth client in the product, which usually means an administrator sets up the connector for their organization. If customers can't create clients, Lucas should use a Client ID Metadata Document (CIMD) or Dynamic Client Registration (DCR) instead. For a URL pattern listing, CIMD and then DCR are preferred whenever customers' authorization servers support them.